For a quick check before writing any application code, a developer on an apartment-building notice board wants to give a configured agent one job and read its answer. The IDs are already in `AGENT_ID` and `ENV_ID`.

Three beta commands of the `ant` CLI drive a Claude Managed Agents session: create it, send a `user.message` event, list the events.

```sh
SID=$(ant beta:sessions create --agent "$AGENT_ID" --environment-id "$ENV_ID" --title "Task" --transform id -r)
ant beta:sessions:events send --session-id "$SID" \
  --event '{type: user.message, content: [{type: text, text: "Summarize X"}]}'
ant beta:sessions:events list --session-id "$SID" --transform 'content.0.text' -r --format json
```

`--transform` extracts a field with a GJSON path, which is how the session ID lands in `SID`. To watch the run live, she must open `ant beta:sessions:events stream` before the send, since the stream delivers only events emitted after it opens.